**Tunnel OAuth setup requirements in Claude Enterprise**

The OAuth setup for an MCP tunnel in Claude Enterprise has three requirements:

- A tunnel that is already running, set up with Helm or Docker Compose, whose configuration you can edit and which has a route to the MCP server.
- An Owner or Primary Owner, who adds the MCP server's connector.
- The metadata of the OAuth authorization server (your identity provider), which is usually published at `/.well-known/oauth-authorization-server` or `/.well-known/openid-configuration`.